A used-car listing assistant is tested on vehicle photos, and its developer wrote a script that base64-encodes each one before building the Claude eval report. Some full-resolution shots are several megabytes.

The hillclimb report build handles the encoding. In the hillclimb state schema v2, which defines the `state.json` rendered into `report.html`, an `Attachment` points to its artifact through `ref`. That string can be a path relative to the flow root, a `data:` URI or a URL, so the hand-encoded values are legal but unnecessary.

```json
{ "kind": "image", "ref": "inputs/hatchback_front.jpg" }
```

At build time a path under 2 MB is inlined as a `data:` URI. A larger file gets a download chip instead. For the big shots to display in the report through a path, the developer needs copies under 2 MB.